**Q: I preinstalled everything on our Linux box, yet Claude Desktop tells users "Claude is installed on this host but didn’t pass its startup check." Where do I start looking?**

Start on the user's device. That sentence belongs to the card `Ask your admin to check Claude’s installation on <host>`, which SSH remote sessions show on devices with `sshHostProgramsPreinstalled` on. Open `ssh.log` in the device's logs directory, where you will find the path involved and the reason that the check failed.

Next, go to the host and run the commands listed under **Check the result** in the install steps for the preinstalled programs. Run them as the SSH user, the account that the session connects with.